Risk detection belongs to self-hosted Claude Managed Agents and runs checks over the recent sessions of agents, reporting the risks that it finds. An administrator turns it on in the console on the organization's own server and, during that setup, chooses which agents it reviews. The self-hosted product itself is available by request: to ask for access, contact your Anthropic account team.